Anthropic operates processes that can clone a memory store belonging to you in Claude Managed Agents. The clone is a newly created store, and it is announced by webhook under the same type as a store you create yourself. If your logs show a creation notice with no matching request from your application, such a clone is a possible explanation. The `data.type` for both cases is `memory_store.created`.